From a terminal, a game studio's build engineer wants a quick look at which files a localization agent's run has, without opening an editor or writing a script. He has the run's ID in a shell variable and Anthropic's `ant` command-line tool installed.

The run is a session of Claude Managed Agents, a beta feature, and `ant beta:files list --scope-id` filters the file list to that session. Filtering by scope requires the beta header `managed-agents-2026-04-01`, which he supplies with the `--beta` flag:

```bash
ant beta:files list --scope-id "$SESSION_ID" --beta managed-agents-2026-04-01
```

The flag is easy to forget, since the Files API is out of beta and otherwise needs no beta header. If he later turns the check into SDK code, the same rule holds: `client.beta.files` does not add the header, so he passes `betas: ["managed-agents-2026-04-01"]` on the list call.